To find out whether an organization can use Enterprise Frontier Safeguards (EFS) yet, a company offering EFS on Claude Platform selects its customer-traffic organization in the Claude Console and opens platform.claude.com/settings/programs, the Programs page. Access is confirmed if the **Enterprise Frontier Safeguards** entry displays a **Configure** button. Its absence on a first look calls for reloading after a few minutes.